**Making an SSH host restriction reach Claude Desktop**

An SSH host restriction supplied through a policy helper goes unread by Claude Desktop; it belongs in the policy or file where that helper is named. Organizations using server-managed settings should put an identical list in two places, the server-managed settings and every computer. Where no server-managed settings are delivered, the default is for Desktop to take the list from a single managed source. These rules govern the managed key `sshHostAllowlist`.